**Q: I've got a folder of patches from the Claude Security plugin's attack surface analysis. My understanding is that nothing has been applied or tested yet and it's on me to check them. Is that right, and is there an order?**

Yes, that's right. Each change proposed by the attack surface analysis in the Claude Security plugin for Claude Code is a patch file that you apply when you choose. No patch has been tested, so read each one before applying it. Order matters for the regression suite, which arrives as a patch of its own. Apply the suite's patch first. Then run the suite before you apply the patches that it tests, and run it again after applying them.